Independent car dealerships on a vehicle-listing writer didn't qualify for zero data retention (ZDR), while the large dealer groups did. The product uses Claude Models on Google Cloud (Google managed), and the independents still need the models that the company's terms cover.

A new Google Cloud project is the place for requests that shouldn't get ZDR, because ZDR there can cover every project linked to the company and the company can't undo it. The developer works in this order:

1. Create the project and set it up to meet the 30-day data retention requirement of the models that it uses.
2. Ask the Anthropic account team to keep ZDR off that project.
3. Leave the project unlinked in the Verification Portal until the team confirms.

Linking early is the step to avoid, even if the portal is already open.